**Memo to organization admins: what switching off the MCP connector does**

The Claude Console gives an organization admin a setting that turns off the MCP connector, the Claude Managed Agents (beta) feature that links agents to Model Context Protocol (MCP) servers. Amazon Bedrock does not have this Console setting. Share the effects below with developers before you change it.

*Sessions that already exist.* They are not ended. They continue with their MCP tools unavailable, and each turn opens with an `mcp_connection_failed_error` for every MCP server. A session with three servers therefore reports three such errors per turn.

*Requests that begin to fail.*

- Creating a session for an agent that has MCP servers.
- Updating a session to add an MCP server.
- Validating an MCP OAuth credential held in a vault, the registered collection of credentials that sessions reference by ID.

*How developers may misread the symptoms.* The error type `mcp_connection_failed_error` is shared with ordinary outages. It also covers a network error, a timeout, or a non-authentication HTTP failure on the way to a server, so a team that hasn't been told may start by investigating its servers.

Failed session creation has a second MCP-related cause as well. In an environment with `limited` networking, creation returns a 400 error when the agent declares a server whose host the environment doesn't allow. A team that sees creation fail should check both the environment's networking and the organization's connector setting.